**Q: I grouped connector usage by RBAC group, added up the rows, and got more than our organization's total. Surely the groups should sum to the whole?**

They aren't meant to. With `group_by[]=rbac_group_id` on the Claude API's beta Get Connector Usage endpoint (`GET /v1/organizations/analytics/connectors`, Claude Enterprise plan, `read:analytics` key), a user is attributed to every group they held at any point during each covered UTC day. Someone who belongs to two groups, or who moved between groups during a day, shows up under both. The grouped rows are therefore not an exclusive partition of your organization and can sum above org-level totals. Use the grouped rows to look at each group individually, and take the organization-wide figure from a request without `group_by[]`.